An epidemiologist on a new laptop copied her chats from Claude for Government Web into Claude Desktop, and also imported a zip file of Claude Desktop data from her old computer. Tidying up, she removed one import, and a conversation she expected the other import to preserve disappeared.

When both the web app import and a zip file import have run, a conversation that is in both is deleted when you remove the older of the two imports. The older one is the lower entry under **Import history** in **Settings > Import & export**.

To get the conversation back, run the other import again. One side effect applies: if that other import is the web app import, your web app projects then appear twice.